**Where `/code-review` and `/code-review ultra` run**

`/code-review` runs locally, inside your Claude Code session. `/code-review ultra`, known as ultrareview and currently a research preview, runs in a cloud sandbox on Anthropic's infrastructure and therefore requires a claude.ai account. There are exceptions: on Amazon Bedrock, Google Cloud's Agent Platform, and Microsoft Foundry ultrareview isn't available, and on Team and Enterprise plans it needs Claude Code v2.1.321 or later. In those cases `/code-review ultra` runs a local review in your session instead.